**Does the Zoom plugin for Claude say anything about the order of calls in an Electron app that embeds Zoom meetings?**

Yes. The partner-built Zoom plugin, which lives in the anthropics/knowledge-work-plugins GitHub repository under `partner-built/zoom-plugin`, includes a Meeting SDK skill. The Electron part of that skill has a page titled "Lifecycle Workflow", at `skills/meeting-sdk/electron/concepts/lifecycle-workflow.md`. That page gives a recommended runtime sequence of seven steps for Electron Meeting SDK integrations, starting with SDK initialization and ending with leaving the meeting and releasing SDK resources. It also includes a text sequence diagram of the calls and three short reasons why the order matters.